Factory gives enterprises three named mechanisms for maintaining control over its autonomous engineering: approvals, policies and audit trails. They appear in the product's Claude Marketplace listing under the heading "Maintain control." Factory is an autonomous software engineering platform powered by Claude, and its listing describes the overall approach as "governed autonomous engineering" for enterprises that continuously build and operate production software.